Clusters at a film post-production house pull images from the company's own registry, so an engineer there has drafted this plan for updating Claude's link to the render farm: edit the config, mirror the images, then check them.

That order is backwards for an MCP tunnel in Claude Enterprise. No file of an install should change until the new release passes verification, which means that cosign 3 or later has confirmed the signature and provenance of the Helm chart, the `tunnel-gateway` image and the `tunnel-client` image.

With three `Verified` lines in hand, the release is deployed by those same digests. This is also the point at which an organization that uses a private registry copies the release to it. If fewer than three lines appear, the engineer leaves the install's files alone and does not deploy the release.